The Cost Optimization page carries Anthropic's current figures for prompt caching in agent loops, where the growing conversation is resent to the Claude API on every turn. The published range is a several-fold cost reduction at high cache hit rates. It works as a sanity bound: after computing how much caching might save on a given workload, a developer compares the estimate with this range before putting it in a report.